**How annualized carry is reached in the LSEG plugin**

Annualized carry for a currency pair is computed once the forward rate and forward points at the target tenor are known. Claude gets those two values from `fx_forward_price`, called with the pair and the tenor. One step earlier, a call to `fx_spot_price` with only the pair provides the mid, bid and ask rates along with the bid-ask spread. These are steps 2 and 3 of `/analyze-fx-carry`, the FX carry trade command in the LSEG Financial Analytics Plugin.